**`screenshot` and `zoom` must return images**

`screenshot` and `zoom` are the two capture members of the browser use tool (`browser_toolset_20260801`) on the Claude API, and no other member is required to put an `image` block in its result. This call, for example, has to be answered with an image:

```json
{
  "type": "tool_use",
  "id": "toolu_01D7FLrfh4GYq7yT1ULFeyMV",
  "name": "zoom",
  "toolset_name": "browser",
  "input": { "region": [0, 0, 400, 300] }
}
```

Setting aside those two and the four tab-management members (`new_tab`, `list_tabs`, `switch_tab`, `close_tab`), every member returns a `text` block holding either its output or a short acknowledgment.